**A maintenance manual that crowds out the conversation**

A developer building an assistant for elevator technicians loads the full maintenance manual into every request. Most questions touch one chapter, yet the whole manual consumes context from the first message.

Agent Skills address this through progressive disclosure: Claude loads information in stages as needed rather than consuming context upfront. This is possible because a Skill is a directory on a filesystem. Its three types of content each load at a different time:

1. **Metadata**, the `name` and `description`, is always loaded at startup.
2. **Instructions**, the body of `SKILL.md`, load when the Skill is triggered.
3. **Resources and code**, the bundled files, load as needed.

The developer puts the general procedure in `SKILL.md` and saves each chapter as a separate reference file that it points to. A chapter then enters context only when Claude reads it.